Priya manages a regional sales team. Her files are in Google Drive, her team talks in Slack, and she moves between a browser, a laptop, and a phone all day. She wants Claude to work with those tools on whichever device she happens to be holding.

Connectors are the Claude feature for this. They allow Claude to work with tools such as apps and databases. Web-based connectors, like the ones for Google Drive and Slack, work wherever Claude is being used: web, desktop, or mobile. Priya's two main tools are therefore usable on all three.

Her phone adds another category. On mobile, Claude can also connect to device-specific apps like Maps and iMessage, in addition to the web-based connectors.